Reading a PDF that is locked with a password takes a decryption step, and that step can fail. One pattern tests `reader.is_encrypted` first, passes the password to `reader.decrypt("password")`, and catches any error with `except Exception as e` to report it:

```python
from pypdf import PdfReader

try:
    reader = PdfReader("encrypted.pdf")
    if reader.is_encrypted:
        reader.decrypt("password")
except Exception as e:
    print(f"Failed to decrypt: {e}")
```

The library at work is pypdf. This code is the troubleshooting entry for encrypted PDFs in REFERENCE.md, the advanced reference of the PDF skill in the research-agent demo of anthropics/claude-agent-sdk-demos.